Some data from a Claude Desktop deployment in third-party (3P) mode can reach Anthropic: crash reports and product analytics unless they are disabled, and usage counts if an organization managed from the Enterprise Admin Console turns on usage analytics. An administrator who wants to learn how Anthropic handles the data it receives finds that description in Anthropic's Privacy Policy at https://www.anthropic.com/legal/privacy.